**`ResourceUpdatedNotificationParams` (MCP 2026-07-28)**

`ResourceUpdatedNotificationParams` defines the parameters of the `notifications/resources/updated` notification in the Model Context Protocol (MCP) 2026-07-28 schema. It has two fields. `uri` is a required string with the URI of the resource that has been updated, and `_meta` is an optional `NotificationMetaObject`. The `uri` value might name a sub-resource of the one the client actually subscribed to, so it does not always equal the subscribed URI.

```typescript
interface ResourceUpdatedNotificationParams {
  _meta?: NotificationMetaObject;
  uri: string;
}
```